"Thread to decision doc" is a Claude Academy use case built on Claude Cowork. It takes a long chat thread or email chain and turns it into an entry in a decision log, which is a running file of a team's decisions. Each entry records three things: what was decided, who owns each next step, and what is still open. Claude Academy lists the use case as taking about 10 minutes.